# How to lay out `hooks/hooks.json`, following the `code-quality` example

These steps rebuild the hook configuration of `code-quality`, the fictional Claude Code plugin that serves as the standard example in the plugin-structure skill of the plugin-dev plugin (repository anthropics/claude-plugins-official). A hook is a prompt or command attached to a named event.

1. Make each top-level key a hook event name. The example uses two, `PreToolUse` and `Stop`.
2. Give each event an array of entries, and give every entry a `matcher` and a `hooks` array.
3. Inside `hooks`, state each hook's `type`, then its `prompt` or its `command`, then a `timeout`.
4. Under `PreToolUse`, set the matcher to `"Write|Edit"`, the type to `"prompt"` and the timeout to 30. The prompt has Claude compare formatting, naming conventions and documentation with the plugin's `code-standards` skill before it modifies code, and suggest improvements where the standards aren't met.
5. Under `Stop`, set the matcher to `".*"`, the type to `"command"` and the timeout to 45. The command runs the plugin's `validate-commit.sh` script, and its path begins with `${CLAUDE_PLUGIN_ROOT}`, the portable path reference for files that belong to the plugin.

The finished file reads as follows:

```json
{
  "PreToolUse": [
    {
      "matcher": "Write|Edit",
      "hooks": [
        {
          "type": "prompt",
          "prompt": "Before modifying code, verify it meets our coding standards from the code-standards skill. Check formatting, naming conventions, and documentation. If standards aren't met, suggest improvements.",
          "timeout": 30
        }
      ]
    }
  ],
  "Stop": [
    {
      "matcher": ".*",
      "hooks": [
        {
          "type": "command",
          "command": "bash ${CLAUDE_PLUGIN_ROOT}/hooks/scripts/validate-commit.sh",
          "timeout": 45
        }
      ]
    }
  ]
}
```